An operations lead at a logistics company worries less about official tools than about what employees build for themselves: a dispatcher uploads a skill, tweaks it a week later, then asks Claude to help write another and saves it. She wonders whether those personal items get any check.

On the Claude Enterprise plan, skill and plugin security scanning covers them. Claude scans each new version of what members upload or edit for themselves, so the dispatcher's tweak is scanned as well as the first upload. Skills that members save with Claude are scanned each time they save one, for the members whose uploads are scanned.

If the organization uses custom roles, she can choose whose uploads are scanned by turning on the **Skill and plugin security scanning** capability per role. If none of a member's custom roles has it, what that member uploads or edits for themselves isn't scanned.